**My `PreToolUse` hook defers a tool call and I resume the Claude Code session later. Which trace does the tool end up in?**

It ends up in the trace of the original turn. When a `PreToolUse` hook defers a tool call, Claude Code's beta distributed tracing saves the trace context of the turn that deferred it. Once you resume the session and the tool re-runs, the tool's spans join that earlier trace.

They appear as children of the earlier turn's `claude_code.interaction` span, the span opened by the user prompt that started the turn. To find the deferred tool's `claude_code.tool` span in your backend, search the trace from the turn where the deferral happened.